"Check which account you're signed in to" is one symptom of a Google Workspace SSO/SCIM email mismatch in Claude Enterprise plans and Console organizations that use SCIM provisioning. It appears when the single sign-on (SSO) callback shows a different email than the one the person entered at login. The mismatch also has a Claude Code symptom: the Claude Code CLI shows an email mismatch error during its authentication flow, which keeps the person from connecting to the organization.